**Q: We're considering the annual Claude Team plan. I assumed "annual" means a year's commitment paid in monthly installments, and that upgrades wait until renewal. Is that how it goes?**

Neither assumption holds. On an annual Claude Team plan, your organization is charged for the whole year up front. Seats can be upgraded partway through, for example from Standard to Premium, and the upgrade cost is prorated for the number of days left in your subscription year. That prorated amount is charged immediately, just as it is on a monthly plan. If you remove members during the subscription year, there's no immediate credit or refund, and their seats become available to assign to other team members.